An immediate refusal, with no output written, is sometimes free and sometimes not on the Claude API. The deciding factor is the refusal's category, because only the billed categories lead to a charge. An attempt that never ran costs nothing, whether it failed to start or was bypassed by sticky routing, which skips the first model on later turns of a conversation. These rules apply to attempts under server-side fallback, a beta feature that sends refused requests to another model.